`tolerations` is the value to set in the Claude Enterprise MCP tunnel Helm chart when the Kubernetes nodes for the stack are tainted. A second value, `nodeSelector`, is added when the pods should be kept on those nodes. Both are chart values for `values.yaml`, where each key should appear just once, because Helm silently keeps only the last block of a repeated key.